**Verbose** is the Claude Code session view that expands tool calls, and it is the way to check a cloud or Remote Control session on claude.ai or in Claude Desktop before sharing it. To switch, open the **⋯** menu after the session title and select **View options** or **Transcript view**. If neither appears, select **More** first. Then select **Verbose** and read the conversation along with its tool calls. When Claude used subagents, open each subagent's row in the conversation to read its work.